Every pull request at a meal-kit delivery company spins up a preview copy of its Claude-powered support chat. One of the build engineers would like each preview to mint a fresh credential at startup, and she has been hunting through the Admin API for the call that does it.

No such call exists. The Admin API lets an organization manage members, workspaces, invites, and API keys from code, but creating an API key is not among its abilities. New keys are created in the Claude Console at https://platform.claude.com/.

Her pipeline therefore has to begin with keys that someone has already made in the Console. Once a key exists, the Admin API can read it, rename it, and change its status, which covers automated housekeeping on the preview keys. The creation step stays in the Console.